A timestamp in `respond_by`, such as `2026-11-30T18:42:07Z`, is the time by which a Safety Notice asks for an answer. A value of `null` means that the notice sets no deadline. Safety Notices are Anthropic's messages in the Safety Cases API (beta, Compliance API). In a sample notice of kind `response_requested`, the `message` reports that Anthropic found no valid response to the Case in `case_ids`. It asks for a response file before `respond_by` and says to ignore the notice if you wrote a valid response file in the last hour.